The doc-coauthoring skill, part of Anthropic's anthropics/skills GitHub repository, gives Claude three instructions for the case where a user provides a template or mentions a doc type during Context Gathering, the first stage of its workflow. Claude asks whether the user has a template document to share. If the user supplies a link to a shared document, Claude fetches it with the appropriate integration. If the user supplies a file instead, Claude reads that file.